**What number should go in `timeout` for a backgrounded hill-climbing eval?**

Pick a value in milliseconds that covers the whole run, normally no higher than 7200000, which is two hours. In the `/claude-api hillclimb` loop it sits on the same `Bash` call that launches the eval runner:

```
run_in_background: true
timeout: 7200000
```

Don't omit it. A background command that has no `timeout` may be stopped after 30 minutes, and eval runs can last hours. Should the runner hit its limit anyway, issue the same command once more. Resume is idempotent, so the run carries on from the point where it was stopped.